Configuration for a Zoom WebSockets integration falls into two groups in the websockets skill of the Zoom plugin for Claude (partner-built, in anthropics/knowledge-work-plugins). One group is the standard `.env` keys, such as `ZOOM_CLIENT_ID` and `ZOOM_CLIENT_SECRET`. The other group, runtime-only values, is kept separate from those keys and has a single entry, which is `ZOOM_ACCESS_TOKEN`.

```
ZOOM_ACCESS_TOKEN
```